**A request trace from our Python app shows Claude API version `2023-06-01`. That date looks ancient. Did our upgrade to `anthropic` 1.x not take?**

That value is expected on 1.x. The dated API version follows the major version of the `anthropic` Python SDK: 1.x releases send `2023-06-01`, and 2.x releases send `2026-10-21`. An old-looking date is therefore no sign of a failed 1.x upgrade.

For proof of which SDK release is installed, ask the package itself:

```bash
python -c "import anthropic; print(anthropic.__version__)"
```

If you want requests to carry `2026-10-21`, that comes with 2.x, and moving to 2.x is an API version migration, handled separately from the 0.x to 1.x SDK upgrade.